Staging works, production does not. A museum's exhibit-research agent starts sessions happily in a test environment with open network access, but the production environment rejects session creation with a 400 error.

Production is a cloud environment with `limited` networking, where the environment keeps a host list called `allowed_hosts`. In Claude Managed Agents (beta header `managed-agents-2026-04-01`), that list also applies to `web_search` and `web_fetch`. Creating a session fails with a 400 when an enabled web tool's `allowed_domains` contains an entry that is not within `allowed_hosts`. A session update that adds such an entry is refused in the same way.

Here `web_fetch` allows `archive.example.org`, while the environment lists only `museum.example.com`. Either of two edits resolves it: add `archive.example.org` to the environment's `allowed_hosts`, or remove it from the tool's `allowed_domains`. The first suits a museum that still needs the archive.